**Are there real numbers on what turning thinking off does to Haiku 5.5? I'd like to see both the speed and the accuracy side.**

Yes. The Claude Cookbook's latency optimization guide, published November 2, 2026, tested it on a claims-agent eval. At `high` effort, turning thinking off on Haiku 5.5 cut median task time (p50) by 1.2 seconds, from 4.9s to 3.7s, and 90th-percentile time (p90) by 6.8 seconds, from 15.7s to 8.9s. Accuracy fell 24 points, from 97.5% to 73.5%. Lowering effort with thinking off saved a little more time but didn't help quality: `medium` scored 70.9% with a 3.4s p50, and `low` scored 72.0% with a 3.3s p50. Latency changes with service conditions, so your timings may differ from run to run.